Claude Opus 5.6, built for long-running agentic coding and knowledge work, is the usual first choice even though it is not Anthropic's most capable model open to all customers. That title belongs to Claude Fable 5.2. Most workloads start with Claude Opus 5.6, and so does the capability-first approach of beginning with a highly capable model. Claude Fable 5.2 comes next if evals at the `xhigh` or `max` effort level still fall short on demanding reasoning or long-horizon agentic work.